Each week a sales engineer's Claude Code cloud scheduled task needs a partner's price feed, but the host is blocked, so she has been pasting the data in by hand. Because the cloud environment is one of her own, she can allow the host herself.

1. Open the **Edit cloud environment** dialog from the cloud scheduled task's form, or from the environment selector where cloud sessions start.
2. Select **Limited** under **Network access**.
3. Add the domain to **Allowed domains**, one per line.
4. Check **Allow package managers** to allow the default allowlist alongside her own domains.
5. Click **Save changes**.

The next run uses the updated allowlist. Selecting **Full** instead gives unrestricted access. Organizations with the unified HIPAA configuration applied skip these steps and follow that configuration's separate network access procedure.